**Finding the OAuth step that fails in an MCP Inspector CLI sign-in**

When a sign-in to an MCP server misbehaves, the useful question is which step failed: metadata for the protected resource or authorization server, client registration, the authorization URL, or the token exchange. The MCP Inspector CLI can log each request and response as its own `[oauth]` line on stderr, with client secrets, PKCE verifiers, codes and tokens redacted, and the failing step appears last. Turn this on with `--oauth-debug`. If nothing is traced because a valid stored token made OAuth requests unnecessary, combine it with `--relogin` to force a new sign-in.